**`web_fetch_requests` reads `0`**

`server_tool_use.web_fetch_requests` (`webFetchRequests` in Java and PHP, `WebFetchRequests` in C# and Go) is a count on the `session.usage` event of Claude Managed Agents (beta). It reads `0` because web fetch requests carry no per-request charge and aren't metered. Its sibling `web_search_requests` works differently: it counts web searches, and each one is priced into the session's list cost, the running total at public list rates that a budget is compared against. Searches are priced at $10 USD per 1,000.